When a Claude Managed Agents session stops working, the client needs to know the cause and whether it must respond, for instance with a custom tool result or a tool confirmation. A value such as `{"event_ids": ["sevt_123"], "type": "requires_action"}` supplies that information, showing that the session is waiting on user action. This object is the `stop_reason` field, and it is delivered on the `session.status_idle` event.